"AI as a learning partner" is a 45-minute lesson in AI Fluency for Students, a course on Claude Academy. It has four objectives. Students learn to tell the difference between using AI to do work and using AI to learn, to apply the 4Ds (Delegation, Description, Discernment and Diligence) to learning contexts, to create an AI learning partner that enhances learning rather than replacing it, and to build a living learning journal that tracks their growth over time.